**Handling errors from Update RBAC Group**

*My rename request might fail with a 403. Is there a specific code to look for, and where in the response would it be?*

The Claude API's beta Update RBAC Group endpoint (`POST /v1/organizations/rbac_groups/{rbac_group_id}`) can return the error code `sandbox_egress_restricted` with HTTP status 403. Read the code from `error.details.error_code` in the response body. Your handler should cover more than that one case, because the endpoint can also return the API's general HTTP errors, as any method can. Keep the endpoint's conditions in mind while debugging: it is available to Claude Enterprise organizations only, and groups provisioned by an identity provider (source type `"scim"`) cannot be modified via the API.